**`content` size and empty values in Create a Memory (Amazon Bedrock, beta)**

The `content` body parameter holds the UTF-8 text of the memory made by the Claude API's beta Create a Memory endpoint on Amazon Bedrock. A memory is a text document at a path inside a memory store. The maximum size of `content` is 100 kB, which is 102,400 bytes. An empty string is accepted too: pass `""` and the endpoint creates an empty memory.

```json
{
  "content": "",
  "path": "/projects/foo/notes.md"
}
```